After an external key config has been removed through the Claude API, the response says what happened and which key was affected. The ID of the deleted External Key comes back as a string in `external_key_id`. The outcome is marked by the `type` field, which a successful Delete External Key call (`DELETE /v1/organizations/external_keys/{external_key_id}`) sets to `"external_key_deleted"`.